**Finance is asking what per-gigabyte markup Anthropic adds when our EFS data sits in our own bucket. What's the rate?**

There isn't one. Anthropic doesn't charge for customer-owned storage, the part of Enterprise Frontier Safeguards (EFS, in beta) that keeps a workspace's data in a bucket in your own cloud account. The spending lands on your cloud bill instead. Your cloud provider charges for the stored data, for reads and writes against the bucket, and for operations on the encryption key, along with any network transfer that applies. Point finance at the cloud account that holds the bucket and key, because that is where these costs appear.